**Reciprocal rank fusion: worked example**

Reciprocal rank fusion scores a text chunk by summing 1/(k + rank) over each ranking. Claude Academy's Building with the Claude API course demonstrates it with k = 1 on three chunks returned by a vector index and a BM25 index:

- Section 2 has vector rank 1 and BM25 rank 2: 1/(1+1) + 1/(1+2) = 0.833.
- Section 6 has vector rank 3 and BM25 rank 1: 1/(1+3) + 1/(1+1) = 0.75.
- Section 7 has vector rank 2 and BM25 rank 3: 1/(1+2) + 1/(1+3) = 0.583.

Section 2 finishes first because it performed well in both indexes.